**Moving from set-valued to single-answer questions**

Switching an agentic search evaluation from questions answered by a set of items to questions with one correct answer affects scoring and leaves the agent alone. In the Claude Cookbook harness, written in Python for the Messages API, that switch keeps the same tool definitions, the same betas and the same `sample()` agent loop. The F1 grader built for DeepSearchQA, `grade_response`, gives way to a single-answer grader, `grade_browsecomp`. The single-answer benchmark that calls for this one swap is BrowseComp.